**One hour by default, for any SPIFFE issuer**

One hour is the default maximum token lifetime on an Anthropic federation issuer. When a workload seeking Claude API access presents a JWT-SVID, the signed JWT form of its SPIFFE identity, whose lifetime is longer than the configured maximum, the token-exchange endpoint rejects it. SPIRE and commercial SPIFFE products face this rule alike. SPIRE operators have two places to keep at or below the limit: any lifetime override on a registration entry, and the server-wide setting, shown here at five minutes as `default_jwt_svid_ttl = "5m"`.